# Turning off web search and Claude in Chrome for Cowork

Oskar owns the Team plan at a translation bureau and wants Claude Cowork to work from the glossaries staff supply rather than from the web. He tightened the outbound network rules under **Code execution**, then saw Claude still searching online and opening pages in a translator's Chrome browser. His members see Chat and Cowork as separate options.

Those rules, called network egress permissions, don't apply to web search or to Claude in Chrome, the option that lets Claude open websites in members' own Chrome. On Team and Enterprise plans, each has its own off switch:

- Web search: turn it off in **Organization settings > Capabilities**.
- Claude in Chrome: turn it off in **Organization settings**.

Oskar should also know that network egress permissions don't apply to web fetch, artifacts, or other MCPs either.